Enterprise search in Claude, the "Ask Your Org" project for Team and Enterprise plans, draws on the plan's normal usage allowance. Search queries made within the project count toward the plan's standard usage limits. In this respect the search project is treated just like other projects and conversations in Claude.